# Troubleshooting Claude Desktop in Claude for Government: missing models, features and hosts

**Symptom: a colleague sees a model in the picker and you do not.**
Check the app version. Claude for Government release 2026.09.22.1 changed the model picker so that a model requiring a newer Claude Desktop stays hidden until the app is updated.

**Symptom: model names or descriptions have not changed.**
Model names, descriptions and effort options come from Anthropic's published model catalog. Release 2026.09.15.1 moved the lookup: beginning with the first Claude Desktop release that supports the setting, the app requests the catalog from your Claude for Government host instead of `downloads.claude.ai`. If the host has no copy, the app goes on using the catalog it already holds.

**Symptom: the Claude Desktop home choice does nothing for some members.**
**Claude Desktop home** is a Config page setting, added in release 2026.09.16.1, that sets Chat, Advanced file analysis, and Cowork in Claude Desktop together. It needs Claude Desktop 1.52386.0 or later, so confirm which version those members run.

**Symptom: a Cowork task cannot reach an IPv6-only host.**
Look at "IPv6 in the sandbox" under Config > Access and models. Release 2026.09.10.1 added it at the tenant, organization, and group levels, off by default. When it is on, Claude Desktop on macOS and Windows lets tools in its sandbox reach IPv6-only hosts during Cowork tasks. The release noted that the setting would take effect once a Claude Desktop release supporting it was available, so turning it on is not enough on an app that lacks that support.